# Annotated lookup table: Opus and Sonnet thinking blocks in Python

A thinking block is reasoning that Claude produced on an earlier turn and that code sends back with the conversation. After a model switch, the new Claude model reads only some other models' blocks. This Python dictionary maps a model that wrote blocks to every model that reads them, with "Claude" left off the names.

```python
READ_BY = {
    "Opus 5.6":   {"Opus 5.6"},
    "Opus 5.5":   {"Opus 5.5", "Opus 5.6", "Sonnet 5.6", "Fable 5.2",
                   "Mythos 5.2", "Fable 5.1", "Mythos 5.1"},
    "Opus 5":     {"Opus 5", "Opus 5.5", "Opus 5.6", "Sonnet 5.6", "Fable 5.2",
                   "Mythos 5.2", "Fable 5.1", "Mythos 5.1", "Fable 5", "Mythos 5"},
    "Sonnet 5.6": {"Sonnet 5.6", "Opus 5.6"},
    "Sonnet 5.5": {"Sonnet 5.5", "Sonnet 5.6", "Opus 5.5", "Opus 5.6",
                   "Fable 5.2", "Mythos 5.2"},
}

def unread(authors, target):
    return [m for m in authors if target not in READ_BY[m]]
```

The Opus entries run one way. Opus 5.5 reads Opus 5, and Opus 5.6 reads both, but Opus 5.5 is missing from the Opus 5.6 set and Opus 5 is missing from both newer sets.

Sonnet behaves alike: Sonnet 5.6 reads Sonnet 5.5, not the reverse. Sonnet 5 has no entry because every Claude model reads its blocks, while Sonnet 5 reads neither newer Sonnet.

Sonnet 5.5 and Haiku 5.5 appear in neither the Opus 5.5 nor the Opus 5 set, so those switches drop the reasoning. Sonnet 5.6's reasoning carries over to Opus 5.6 and no other model.

`unread` takes a list because a history that has switched several times holds blocks from several authors, and each one needs its own check. It has no platform argument, since model switches work the same way on every platform. Use the result for planning only: send the whole history, because the API drops unusable blocks for that request without an error.